# Same folder or new folder? Choosing how to rerun the bucket's Terraform

The Terraform file for a Google Cloud Storage bucket under customer-owned storage (Enterprise Frontier Safeguards, beta) is applied from a folder you keep. After a failed apply or a failed **Test setup** in the Claude Console, the first choice is whether to stay in that folder.

## Stay, and reuse the original values

- **The failure has no documented fix of its own.** Apply once more from that folder, changing no values.
- **The project is new and Google Cloud refuses a grant or the bucket.** Let 10 minutes pass, then apply.
- **Terraform prints "Instance cannot be destroyed." or "organization_id differs from the value that Terraform's state keeps".** Supply exactly what the first apply received.

That last case has one exception. If the first apply itself used an incorrect `organization_id`, leave everything untouched and contact your Anthropic account team.

## Leave, and begin in an empty folder

Two situations call for a restart. In both, first delete the storage destination, which is the Console's name for Anthropic's record of the bucket (External Storage in the Admin API). Then repeat the create-and-test steps with a different bucket name in a new empty folder.

| Situation | Left behind by the first apply |
| --- | --- |
| The bucket name is already taken | Key and roles |
| **Test setup** or the activate request reports that another organization has used the bucket | Bucket, key and roles |

## Applying the rule

Suppose the first run passed `bucket_name=acme-claude-retention` and a teammate's later run fails with "Instance cannot be destroyed." The answer is to rerun with the first command's values, provided its `organization_id` was right. Had Google Cloud instead reported `acme-claude-retention` as taken, the team would delete the destination, choose another name and download the file into a fresh folder.